`EnvironmentWorker`, the SDK worker for self-hosted Claude Managed Agents sandboxes, reacts when a session with memory stores (beta) goes idle: it uploads changed memory files right away. That idle step is upload-only, so nothing is downloaded and nothing is deleted. If no more tool calls happen, no further syncing takes place until the final sync, which runs when the session ends or reaches the worker's idle limit.